**What numbers do I actually get per project from Claude's project analytics? I assumed every metric is always an integer I can chart.**

Each row of Get Chat Project Usage (`GET /v1/organizations/analytics/apps/chat/projects`) holds three metrics, and one of them is not always a number.

- `message_count` counts messages sent in the project.
- `distinct_user_count` counts the different users who used the project.
- `distinct_conversation_count` counts the different conversations in the project.

The third field can be null. That happens on aggregated rows where a distinct count cannot be computed, so your charting code has to handle a missing value there. The other two are typed as plain numbers. This beta endpoint serves Claude Enterprise organizations and requires an API key with the `read:analytics` scope.